Analyzing data in detail without writing SQL queries is a claim made in one Claude marketplace listing: users work in natural language and uncover insights that way. The data in question is held in Sigma and is reached from the Claude interface. That listing belongs to the Sigma connector, whose stated aim is to help users "act faster" on their data.